Two engineers at the same robotics startup compared notes. When Claude Code handed part of a job to a helper, Femi's session carried on with other work, while Ingrid's did not behave that way. She asked when she would get the same thing.

The helpers are subagents, and running them in the background had been a gradual rollout, so not everyone had it at once. Claude Code 2.1.198 made it the default. From that version, subagents run in the background, Claude keeps working while they run, and Claude is notified when they finish. Ingrid gets this behavior by default on 2.1.198 or later.

Femi also asked about the status of Claude in Chrome. The 2.1.198 changelog entry answers that too: Claude in Chrome became generally available in the same release.